Does your Model Context Protocol (MCP) server run locally? Do you need its prompts or resources, or more control over the connection with the base SDK? A yes to any of these points to the Anthropic SDK's client-side MCP helpers, which convert MCP types for a connection that you manage. If the server is remote, reachable at a URL, and tool support is all you need, send the `mcp_servers` parameter to the Claude Messages API instead. That parameter is part of the beta MCP connector.